**Handling a permission-gated custom tool from start to finish**

Some calls to your own tools in Claude Managed Agents (beta) can't proceed until you approve them. Handling one takes three actions. First, send `user.tool_confirmation`, the same approval event that other tool calls use. Second, if you allowed the call, execute the tool yourself. Third, report what it produced with `user.custom_tool_result`. Stopping after the first action leaves an allowed call incomplete. You recognize these calls by an `evaluated_permission` of `ask`, a field written `EvaluatedPermission` in C# and Go and `evaluatedPermission` in Java and PHP.